The `x-should-retry` response header matters across the Compliance API's server-side errors. For a 500 Internal Server Error, check it before any retry. For 502, 503, 504 and 529, which are transient, retry with exponential backoff, except when the header is `false`. The rule for those four statuses has its own exceptions: local sessions temporarily unavailable, a delete not run, and Security posture errors.